Before a newsroom's agent publishes a correction through the site's own publishing function, an editor clicks Approve. The first version of the client published in the same click handler, immediately after sending the approval.

With Claude Managed Agents async tools (a session created with `async_tools={"type": "enabled"}`, where the agent keeps working during calls), approval and execution are separate steps. Any tool-use event whose `evaluated_permission` is `ask` needs the client to allow or deny it when it arrives. In Python:

```python
client.beta.sessions.events.send(session.id, events=[
    {"type": "user.tool_confirmation", "tool_use_id": call.id, "result": "allow"}
])
```

The publishing function is a custom tool, meaning the client's code runs it. The client starts an allowed custom tool only when the server echoes the confirmation, so the click handler should send the answer and leave the start to the echo. While the editor decides, the approval holds only this call and not the agent.